Working from a café, the technical lead of a plant-identification app tries to give a colleague full control of the company's Claude Console organization from her terminal. The same kind of request succeeded at the office last week; today it returns a 400.

Managing admins through the Admin API means inviting an admin, giving a member the admin role, or changing or removing an admin, and only some credentials can do it. An access token obtained by signing in with the `ant` CLI qualifies under two conditions. The person who signed in must be an admin. And if IP allowlisting is on for the organization, the token must be used from an address on the list.

She is an admin, so the café's network is the thing to check. Sending the role change, `POST /v1/organizations/users/{user_id}`, from an allowlisted address satisfies the second condition.